**Q: How does a client tell one MCP resource from another, and how does it know what kind of content it's getting?**

Each resource in the Model Context Protocol (MCP) has its own unique URI, and that URI is what identifies it. A document on disk might be `file:///path/to/document.md`, while a month of calendar data might be `calendar://events/2027-06`.

For the content type, a resource can declare its MIME type so that the content is handled appropriately. When a client reads the calendar resource, for example, the returned item can carry the type next to the URI:

```json
{
  "uri": "calendar://events/2027-06",
  "mimeType": "application/json",
  "text": "{\"busy\":[{\"startDate\":\"2027-06-03\",\"endDate\":\"2027-06-04\"}]}"
}
```

Here `application/json` indicates that `text` holds JSON.